Developers who want computer use on Claude Opus 5.6 have one tool type available. Declarations carried over from an older integration, `computer_20250124` or `computer_20251124` for instance, fail with status 400. On the Claude API, the failure is easy to recognize, because the message begins `'claude-opus-5-6' does not support tool types:` and names the offending type. The supported declaration is a toolset:

```python
tools=[{"type": "computer_toolset_20260801"}]
```